# Postmortem: a "restore reasoning" button that invalidated Claude API thinking

**Background.** This illustrative chat product replays `thinking` blocks to the Claude API. Under preserved thinking, the API verifies each replayed block against the history that precedes it. Users could hide the reasoning of old turns to shorten requests, and bring it back later.

**Timeline.** A conversation held thinking blocks A, B and C, each in its own turn.

- The user hid A. The client sent B and C, an unbroken run with the oldest block removed, and both stayed valid.
- The conversation went on and produced D and E.
- The user restored A. D and E became invalid.

**Cause.** Putting a removed block back invalidates the blocks produced while it was gone. D and E were generated during A's absence.

**Second defect.** The interface also let users hide any single turn's reasoning. Hiding B from A, B, C removes a block from the middle, which invalidates every block after it.

**Corrective actions.**

1. Hiding is now permanent for the request history. The display may show A again, but the client does not resend it.
2. Only three omissions are offered: oldest blocks first, newest blocks, or all of them. Each costs the reasoning left out and leaves the kept blocks valid.
3. Thinking blocks with no other block between them in a turn are treated as one unit, since they are checked together and must be omitted all or none. The `prefix_diff.py` diff script does not test this rule, so the team wrote its own test.
4. Hiding is disabled for an assistant turn whose `tool_use` still awaits its `tool_result`, because that turn should keep its thinking.